A department head preparing a budget request needs a short list of what an AI assistant has done for a real company, split across design, engineering, writing and business work. Anthropic's customer story about Canva, the design and collaboration platform, gives four outcomes. With Claude, Canva democratizes prototyping, so employees can create designs without specialized tools. It boosts engineering productivity through code generation. Team members can quickly write copy in the correct tone and nuance, which helps with polishing content and keeping the brand voice consistent. Business teams can create custom solutions independently. These are the benefits as Anthropic's story reports them for Canva, and together they cover prototyping, coding, copywriting and the work of business teams.